**Questions and answers: spelling a Claude request in PHP, Ruby, Java and Rust**

*Is the token limit `max_tokens` or `maxTokens`?*
It depends on the Anthropic SDK. PHP takes the named argument `maxTokens`, and Java has the builder method `.maxTokens(1000)`. Ruby uses the keyword `max_tokens`, and Rust has `.max_tokens(1000)`.

*What does a Messages API request look like in PHP?*
Create an `Anthropic\Client`, then call `create` with named arguments. `Model` here refers to `Anthropic\Messages\Model`.

```php
$client = new Client();
$message = $client->messages->create(
    model: Model::CLAUDE_OPUS_5_6,
    maxTokens: 1000,
    messages: [['role' => 'user', 'content' => 'What is geothermal energy?']],
);
```

*How does Ruby express the same request?*
After `require "anthropic"`, it looks much like the PHP version, with hashes in place of associative arrays.

```ruby
client = Anthropic::Client.new
message = client.messages.create(
  model: Anthropic::Model::CLAUDE_OPUS_5_6,
  max_tokens: 1000,
  messages: [{role: "user", content: "What is geothermal energy?"}]
)
```

*Which of these SDKs use a builder?*
Java starts with `MessageCreateParams.builder()` and Rust with `MessageCreateParams::builder()`. Each ends the chain with `build()` and passes the result to `client.messages().create(params)`, to which Rust appends `.await?`. The PHP and Ruby calls above hand their values straight to `create`.

*Is the model constant written the same way everywhere?*
Three languages share the uppercase form: `Model::CLAUDE_OPUS_5_6` in PHP, `Anthropic::Model::CLAUDE_OPUS_5_6` in Ruby and `Model.CLAUDE_OPUS_5_6` in Java. Rust spells it `Model::ClaudeOpus5_6`.

*Do I write `role` myself?*
In the PHP and Ruby requests you do, setting it to `user` beside `content`. Java's `addUserMessage("...")` and Rust's `MessageParam::user("...")` take only the text of the message.